**Porting notes: carrying a Python vault call into Java, PHP, C# or Go**

Vaults in Claude Managed Agents (beta, header `managed-agents-2026-04-01`) hold an end user's credentials for third-party services. An `environment_variable` credential gives the agent's sandbox an opaque placeholder and swaps in the real secret as a request leaves. This Python SDK call, where `client` is the SDK client and `vault` is an existing vault, is the version to port:

```python
env_credential = client.beta.vaults.credentials.create(
    vault_id=vault.id,
    display_name="Notion API key for sandbox",
    auth={
        "type": "environment_variable",
        "secret_name": "NOTION_API_KEY",
        "secret_value": "ntn_your-secret-here",
        "networking": {
            "type": "limited",
            "allowed_hosts": ["api.notion.com"],
        },
        "injection_location": {"header": True},
    },
)
```

The response resolves both location fields: `header` is True and `body` is False.

| Python | Java | PHP | C# | Go |
| --- | --- | --- | --- | --- |
| `injection_location` | `injectionLocation` | `injectionLocation` | `InjectionLocation` | `InjectionLocation` |
| `header`, `body` | `header`, `body` | `header`, `body` | `Header`, `Body` | `Header`, `Body` |
| `secret_name` | `secretName` | `secretName` | `SecretName` | `SecretName` |
| `mcp_server_url` | `mcpServerUrl` | `mcpServerURL` | `McpServerUrl` | `MCPServerURL` |

Keep `injection_location` at the same level as `networking` inside `auth`. It is optional, and its two booleans say whether the secret may be written into request headers and into the request body.

Check how the ported code handles an unset value. A request with no `injection_location` object creates a credential that substitutes in both places. A request that carries an explicit `null`, whether for the object or for one of its fields, gets a 400 error saying "omit the field instead".

When comparing old and new code side by side, point them at separate vaults. A `secret_name`, or an `mcp_server_url` on MCP credentials, has to be unique among a vault's active credentials, so the second program to create `NOTION_API_KEY` in the same vault receives a 409.